**Q: Once Claude has queued everything in HubSpot, how do I know it all landed? I'm using the social-content-engine skill from Anthropic's Small Business plugin.**

After all posts are staged, the social-content-engine skill tells Claude to verify the scheduled queue:

```
GET /marketing/v3/social/posts?status=SCHEDULED&campaignId=<campaign_id>
```

Claude is to show the results in a table with the date, channel, first 60 characters of the caption and status, and to give you the direct campaign link, `https://app.hubspot.com/content/{portalId}/social/campaigns/{campaign_id}`. The skill also has Claude tell you: "Posts are scheduled and will publish automatically. You can cancel or edit any post in HubSpot before the send time." Any change you want has to be made before that time arrives.